Nadia, an Enterprise plan admin, opens her company's shared environment from the Code tab in Claude Code on the web to make a change, and finds no field she can edit. An internal how-to also tells her to check a setting called "Web", which she cannot find.

Both surprises trace to the Claude Code 2.1.277 release (September 18, 2026). On Team and Enterprise plans, organization environments began opening from the Code tab as a read-only summary. Editing sits under Admin settings → Cloud environments, so Nadia makes her change there.

The admin Claude Code setting labeled "Web" was renamed "Cloud sessions" in that release, and the redundant read-only Mobile row beneath it was removed. Her how-to needs the new label and the new path for editing.